**Decision guide: task tools, agent teams and forks in Claude Code**

Four environment variables govern how Claude Code tracks and distributes work. The right one depends on what needs to change.

**The session has no task-tracking tools.** Claude Code supplies these tools by default only on certain models. Set `CLAUDE_CODE_ENABLE_TODO_TOOLS=1` to get them on every model. This requires Claude Code v2.1.233 or later.

**The session has task tools, but the older one is wanted.** `CLAUDE_CODE_ENABLE_TASKS` chooses which set is provided in sessions that have task tracking. The default set is the Task tools: `TaskCreate`, `TaskUpdate`, `TaskGet` and `TaskList`. A value of `0` substitutes the legacy `TodoWrite` tool.

The names of those two variables can mislead. `CLAUDE_CODE_ENABLE_TODO_TOOLS` is about availability across models and does not select `TodoWrite`; the choice of tools still belongs to `CLAUDE_CODE_ENABLE_TASKS`. Getting `TodoWrite` on a model that has no task tracking by default therefore takes both:

```bash
export CLAUDE_CODE_ENABLE_TODO_TOOLS=1
export CLAUDE_CODE_ENABLE_TASKS=0
claude
```

**Agent teams are needed.** They are experimental and disabled by default. Opt in with `CLAUDE_CODE_EXPERIMENTAL_AGENT_TEAMS=1`.

**Claude should wait for a subagent.** Fork mode, which lets Claude start forks on its own, is on by default. Set `CLAUDE_CODE_FORK_SUBAGENT=0` to turn it off; letting Claude wait for a subagent is one reason to do so.

| Goal | Variable | Value |
|---|---|---|
| Task tracking on every model | `CLAUDE_CODE_ENABLE_TODO_TOOLS` | `1` |
| Legacy `TodoWrite` | `CLAUDE_CODE_ENABLE_TASKS` | `0` |
| Agent teams | `CLAUDE_CODE_EXPERIMENTAL_AGENT_TEAMS` | `1` |
| Fork mode off | `CLAUDE_CODE_FORK_SUBAGENT` | `0` |